A developer building an internal tool for a grants office starts a long multi-agent review of applications from Python. He assumes that background work means silence until the end, so he plans to watch the output folder for new files as a sign of life.

Watching the folder is unnecessary with a Claude Code dynamic workflow, which is a JavaScript orchestration script that Claude writes and the runtime executes in the background. When the workflow is launched through the Python Agent SDK, the `query()` stream stays live, and progress events flow back on it while the agents run. He keeps iterating over the same stream:

```python
async for msg in query(prompt=prompt, options=options):
    if isinstance(msg, TaskProgressMessage):
        print("agents still working:", msg.usage.get("tool_uses", 0), "tool calls")
```

Dynamic workflows require Claude Code v2.1.154 or later. Python Agent SDK versions from 0.2.90 onward bundle a compatible CLI.